**Q: I'm new to all this. What workshops did Anthropic's own people lead at Code w/ Claude 2026 Tokyo?**

The Code w/ Claude 2026 Tokyo agenda included these workshops led by Anthropic staff, with times in Japan Standard Time (JST):

- Jason Schwartz was listed for "How we Claude Code" at 10:00–10:45.
- Koki Yoshida was listed for "Ship your first Managed Agent" at 11:00–11:45.
- Sam Jiang was listed for "Agents that remember" at 12:00–12:45.
- Liam Plambeck was listed for "Agent Battle: Mine the most diamonds in 45 minutes" at 15:00–15:45.

Each of these four workshops had a 45-minute slot. Workshops were a separate category on the agenda from the Founder stage and Builder stage sessions.